**Q: I just got a Cardputer from the Code-with-Claude Makers program. What does `/maker-setup` actually do?**

`/maker-setup` is the onboarding slash command of the cwc-makers plugin, which lives in Anthropic's anthropics/claude-plugins-official repository. Its file is `commands/maker-setup.md`. Running it has Claude do three jobs for your Code-with-Claude Makers Cardputer: fetch the build-with-claude repo, flash firmware, and install the Claude Buddy apps. The command starts from the assumption that you have a Cardputer-Adv from claude.com/cwc-makers already plugged in over USB-C, so connect the device before you type it. The plugin's README calls `/maker-setup` the intended entry point and gives this install line:

```
/plugin install cwc-makers@claude-plugins-official
```